**Questions and answers about the Swagger Contract Testing plugin**

*Under which categories does the Claude marketplace list Swagger Contract Testing?*
It appears under Engineering, APIs and Code.

*What does its developer tier mean?*
The tier is Verified. Plugins in that tier come from developers whose identity has been verified by Anthropic.

*How many skills does it have?*
There are seven. Two are generators (`asyncapi-generator` and `oas-generator`), two are parsers (`asyncapi-parser` and `openapi-parser`), and the other three are `drift-testing`, `pact-coverage` and `pactflow`.

*Does the `pact-coverage` agent depend on one particular tool?*
No. According to the plugin's listing, this agent, which shares its name with one of the skills, runs Pact consumer coverage with any code-intelligence or knowledge-graph tool that is available. Named examples include ripwire, codebase-memory-mcp, repowise, graphify and Aider repo-map. It can also work with plain Read/Grep/Glob.

*Can the plugin help if a programming language has no Pact library?*
That is the stated purpose of the `pact-implementor` agent. It is specialized for building a new Pact client library from scratch, in any language, when that language lacks a Pact implementation.

*Which part looks after an existing Pact setup?*
Maintenance of the Pact ecosystem falls to the `pact-maintainer` agent. Its listed tasks include updating consumer tests, repairing verifications that fail, clearing out old versions or stale branches, and auditing how healthy a PactFlow workspace is.